# Questions About 403 Refusals from Sign Out User

Sign Out User (`POST /v1/organizations/users/{user_id}/sign_out`) is the Claude Admin API endpoint that signs a member out of Claude everywhere while keeping them in the organization. It is in beta for Claude Enterprise organizations. Some targets are protected, and the refusals below all have status `403`.

**How do I tell one 403 from another?**
Read `error.details.error_code` in the response body. The status alone does not identify the cause.

**The target is a membership admin. Which code appears?**
Either of two can. `cannot_sign_out_membership_admin` concerns the person who owns the credential: the user that the API key or token belongs to is not allowed to sign out membership admins. `cannot_sign_out_privileged_member` concerns an OAuth token that cannot sign out such a member.

**Does `cannot_sign_out_privileged_member` cover anyone else?**
Yes. The OAuth token is also refused for a member whose roles grant owner, user management, or identity and access management.

**What does `cannot_sign_out_managed_member` mean?**
The member's role is `managed`, and the API key or token in the request is not one that can sign them out. The error message lists the keys and tokens that can, so read it before choosing another credential.

**Is every 403 about the target's role?**
No. An API key without the `write:members` scope gets `403` in a Claude Enterprise organization, and the endpoint can also return `sandbox_egress_restricted` with that status.